# Decision Guide: Does the Beta Zoom GraphQL API Cover the Job?

The GraphQL reference in the Zoom plugin, a partner-built plugin in Anthropic's knowledge-work-plugins repository, lists which Zoom entities the beta GraphQL API can read (query) and change (mutation). Checking the entity first shows whether GraphQL fits a task.

| Entity | Query | Mutation |
|---|---|---|
| Users | Full | Full |
| Meetings, Webinars | Full | Partial |
| Cloud Recordings, Dashboards | Full | None |
| Chat Channels, Groups, Reports | Partial | None |

**If the task reads and writes users,** GraphQL supports both. Users is the one entity with complete coverage in each column.

**If the task changes meetings or webinars,** expect gaps, because mutations for them are only partly supported even though queries are fully supported.

**If the task changes recordings, dashboards, chat channels, groups or reports,** the beta lists no mutations for them. Reading is complete for the first two and partial for the other three.

**If the task gathers related data,** GraphQL's design matters most. The reference describes REST as 600+ endpoints with fixed data, where multiple resources take multiple requests and over-fetching (receiving unneeded data) is common. GraphQL uses a single endpoint, lets the client pick exact fields, and returns multiple resources at once. In the reference's examples, one `meeting(id: $meetingId)` query brings back the meeting's details, its `host` and its `participants`, each participant with `name`, `email`, `joinTime` and `leaveTime`. A user's meetings are listed by placing `meetings(first: 50)` inside `user(id: $userId)`.